**So I asked my agent to print `GITHUB_TOKEN` and got some string beginning with `cma_ph_`. That isn't my token! Is the credential broken? Self-hosted Claude Managed Agents, egress gateway on.**

That output is correct. With an environment variable credential, the sandbox holds only a placeholder, and placeholders start with `cma_ph_`. You have done half of the standard gateway check.

For the full check, create a session with the credential's vault and have the agent run both commands. The example assumes a credential named `GITHUB_TOKEN` that lists `api.github.com`:

```bash
printenv GITHUB_TOKEN
curl -sS -H "Authorization: Bearer $GITHUB_TOKEN" https://api.github.com/user
```

The `curl` call should return the profile of the GitHub account that owns the token. It succeeds because the egress gateway replaced the placeholder with the real token as the request passed through.